**Which header goes with turn-scoped system messages on the Claude API**

A developer who wants a system message to apply to one turn and then sit in history without token cost sets its `clear_at` field to `next_user_message`. Anthropic named this Claude API beta turn-scoped system messages and announced it on September 1, 2026, alongside per-message effort and progress notes from thinking. The header for this particular beta is:

```
mid-conversation-system-clear-at-2026-08-21
```